**The `auth` object of a `static_bearer` credential response**

`static_bearer` is the credential type for a fixed bearer token used with an MCP server, stored in a vault through the Claude API's Managed Agents beta. When Create a Credential (`POST /v1/vaults/{vault_id}/credentials`) succeeds for this type, the response's `auth` object holds just two fields, `mcp_server_url` and `type`. The `token` from the request is left out, because the API never returns a credential's sensitive fields in responses.

```json
"auth": {
  "mcp_server_url": "https://example-server.modelcontextprotocol.io/sse",
  "type": "static_bearer"
}
```